`AuthServiceEventListener` is a C++ class in the Meeting SDK Linux reference of the partner-built Zoom plugin (anthropics/knowledge-work-plugins). It implements `IAuthServiceEvent` from `auth_service_interface.h`, takes a completion callback in its constructor, and calls it only when authentication returns `AUTHRET_SUCCESS`. Its other four overrides are empty.

```cpp
#include "auth_service_interface.h"

class AuthServiceEventListener : public IAuthServiceEvent {
public:
    AuthServiceEventListener(void (*onComplete)()) 
        : onAuthComplete(onComplete) {}
    
    void onAuthenticationReturn(AuthResult ret) override {
        if (ret == AUTHRET_SUCCESS && onAuthComplete) {
            onAuthComplete();
        }
    }
    
    void onLoginReturnWithReason(LOGINSTATUS ret, IAccountInfo* info, LoginFailReason reason) override {}
    void onLogout() override {}
    void onZoomIdentityExpired() override {}
    void onZoomAuthIdentityExpired() override {}

private:
    void (*onAuthComplete)();
};
```